**Constructors with nothing left to take in Go SDK v2**

A union constructor that accepted only `type_` had no argument left once Claude Go SDK v2 (API version `2026-10-21`) turned one-value `type` fields into constants, so four beta constructors were removed. They are `BetaOutputBehaviorParamOfCreateNew`, `BetaManagedAgentsCredentialNetworkingParamsOfUnrestricted`, `BetaManagedAgentsMultiagentRosterEntryParamsOfBetaManagedAgentsMultiagentSelfs`, and `BetaManagedAgentsEventParamsOfUserInterrupt`. For each, point the union's field at an empty struct. A Managed Agents user interrupt event is written as `BetaManagedAgentsEventParamsUnion{OfUserInterrupt: &anthropic.BetaManagedAgentsUserInterruptEventParams{}}`.